To speed up a brewery's batch-scaling assistant, a developer told Claude Sonnet 5.6 to reply directly. Responses now arrive faster, but scaling a recipe through volume, malt weight and hop additions sometimes yields a wrong quantity.

On Claude Sonnet 5.6, asking for a direct answer can cause mistakes in multistep calculations. The model uses adaptive thinking, deciding per request whether to think, and a general line such as `Answer directly without deliberating.` carries that risk for work like recipe scaling.

There is a model-specific way to reduce Claude Sonnet 5.6's thinking: its prompting guide provides system prompt text for the purpose, and the conversation should start with that text. The developer removes the direct-answer instruction, puts the guide's text in the system prompt from the first turn, and reruns the same batches to compare answer quality and latency.